**Runbook: applying the EFS Terraform file again under domain-restricted sharing**

*Scope:* a Google Cloud Storage bucket used for customer-owned storage in Enterprise Frontier Safeguards (EFS, beta), where a later Terraform apply adds or replaces a grant to Anthropic's accounts.

**Background.** Domain-restricted sharing limits IAM grants to members of your Google Cloud organization, and organizations created on or after May 3, 2024 have it by default. When it blocks the required accounts, the apply halts with a message such as "One or more users named in the policy do not belong to a permitted customer."

**1. Find out how the first apply got through.** `constraints/iam.allowedPolicyMemberDomains` can name only whole organizations, which leaves two approaches:

* *Replacement.* The project enforces `constraints/iam.managed.allowedPolicyMembers`, listing your own organization and the required accounts, and overrides the domains constraint.
* *Temporary removal.* Someone took the domains constraint off the project, applied, and restored it.

**2. Act on the answer.** With temporary removal, do the same three moves again: remove, apply, restore. This repeats at every apply that adds or replaces a grant. With replacement, confirm that the managed constraint still lists every required account individually, with `serviceAccount:` in front of each address.

**3. Cover every constraint.** Each constraint that applies to the project needs the change.

**4. Check the other barriers.** A VPC Service Controls perimeter needs an ingress rule admitting Anthropic's accounts, from any source, to `storage.googleapis.com`. IP filtering and IAM deny policies must not reach those accounts.

**5. Wait, then apply.** Give any policy edit up to 15 minutes to take effect.